`{"type": "file", "file_id": file_id}` is the `source` value that connects a Claude API `document` block to a file uploaded through the Files API. The `file_id` is the `id` returned by the upload. In Python, the block for a cited request is:

```python
{
    "type": "document",
    "source": {"type": "file", "file_id": file_id},
    "title": "Document Title",
    "citations": {"enabled": True},
}
```

Nothing in this shape changes between an uploaded plain text file and an uploaded PDF.